**Keeping the bash working directory fixed in Claude Code**

Two additions shipped together on June 9, 2025, in Claude Code 1.0.18. One made streaming input available without needing the `-p` flag. The other served users who want the bash commands run by Claude Code to stay in a frozen working directory. That behavior is controlled through an environment variable named `CLAUDE_BASH_MAINTAIN_PROJECT_WORKING_DIR`.